**Steps for filling an empty template with the pitch-deck skill?**

There are five phases, which together make up the Template Population Workflow of the pitch-deck skill in Anthropic's anthropics/financial-services repository. Claude extracts and validates source data, maps content to template sections, populates slides with proper formatting, validates and fixes until the deck is clean, and ends with final verification. The skill supplies a checklist to copy and use for tracking progress:

```
Pitch Deck Progress:
- [ ] Phase 1: Extract and validate source data
- [ ] Phase 2: Map content to template sections
- [ ] Phase 3: Populate slides with proper formatting
- [ ] Phase 4: Validate → Fix → Repeat until clean
- [ ] Phase 5: Final verification
```